`GET /v1/organizations/telemetry_destinations/{destination_id}` is the Claude API endpoint named Retrieve a Telemetry Destination. It sits among the beta organization endpoints. A call reads a single telemetry destination, meaning an OpenTelemetry endpoint that receives exported spans, and reports three things about it: how the destination is configured, what state it is in, and the results of its most recent deliveries.